# Lab exercise: predict what a Python URL policy allows

In the beta browser toolset of the Python SDK, a URL policy is a function that you write and pass as `url_policy`. The SDK runs it before your driver's `navigate`, handing it a `BetaURLContext` and the URL as the model wrote it. Returning nothing allows the URL. Raising `ToolError` refuses it: `navigate` is skipped and Claude reads the message.

```python
import re
from urllib.parse import urlsplit

from anthropic.tools import ToolError
from anthropic.tools.browser import BetaURLContext

ALLOWED_HOSTS = ("example.com", "iana.org")
SCHEME_PREFIX = re.compile(r"[a-z][a-z0-9+.-]*:", re.IGNORECASE)


def is_allowed(url: str) -> bool:
    if url.lower() == "about:blank":
        return True
    with_scheme = url if SCHEME_PREFIX.match(url) else f"https://{url}"
    try:
        parts = urlsplit(with_scheme.replace("\\", "/"))
    except ValueError:
        return False
    host = parts.hostname or ""
    listed = any(host == name or host.endswith(f".{name}") for name in ALLOWED_HOSTS)
    return parts.scheme in ("http", "https") and listed


def url_policy(context: BetaURLContext, url: str) -> None:
    if not is_allowed(url):
        raise ToolError(f"blocked: {url} is not on an allowed host")


browser = MyBrowser(backend, url_policy=url_policy)
```

`MyBrowser` is your subclass of `BetaAbstractBrowserToolset20260801`, and `backend` is your object that controls the browser.

**Decide on each URL, then check.**

1. `iana.org`: allowed. A supported model such as `claude-opus-5-6` can omit the scheme, so `https://` is added before the host is read.
2. `http://www.iana.org`: allowed, because the host ends with `.iana.org`.
3. `https://fakeiana.org`: refused, since the host neither equals a listed name nor ends with a dot plus one.
4. `https://other.test\@iana.org`: refused. Browsers read a backslash as a slash in web URLs, and after the replacement the host is `other.test`.
5. `about:blank`: allowed.

**Follow-up.** In case 1, which string does `navigate` receive? It gets the bare `iana.org`. Add the scheme in the driver with the same test, so that the opened URL is the checked URL.

This policy is an example and isn't production grade. Any URL policy sees only `navigate` URLs and doesn't act as a network control.